**Q: I set `NODE=none` because my runner is on a plain VM, and assumed that just skips a test. Why am I seeing lines about `smc` and Multipath TCP?**

`NODE=none` swaps one set of checks for another. For a self-hosted Claude Code runner directly on a VM, `egress-check.sh`, the egress rule test for the self-hosted Agent Proxy (public beta), checks kernel settings in place of node addresses:

- The `smc` and `rxrpc` modules must be off, so the last line of `modprobe -n -v` for each starts with `install /bin/false`.
- Multipath TCP must be off, with `/proc/sys/net/mptcp/enabled` absent or set to 0.
- `/etc/request-key.d/dns_resolver.conf` must contain this exact line:

```text
create dns_resolver * * /bin/false
```

A setting that isn't in place prints a `FAIL` line.